**Is there a ready-made way to send what happens in my Claude Code sessions to Langfuse? I'm new to all this and not sure what to search for.**

Yes. The plugin to look for is Langfuse Observability, listed in the Claude marketplace at claude.com/marketplace/plugins/langfuse-observability. Its listing describes it as "The Langfuse x Claude Code Observability Plugin".

The plugin does two things, according to that listing. It instruments Claude Code sessions with OpenTelemetry-compatible tracing, meaning that it adds tracing to the session so that its activity is recorded as trace data. It then sends that trace data to Langfuse, which is the destination the listing names for the traces.